Lucía's TypeScript agent renames variables across a large codebase on her laptop. Approving each file change is slow, and she wants edits in general to go through without listing a pattern per folder.

A bare-name allow rule in the Claude Agent SDK suits this. It is just the tool's name, with no pattern after it:

```typescript
const options = {
  allowedTools: ["Edit"]
};
```

The entry auto-approves most calls to `Edit`, but not all. Exceptions include `Edit` and `Write` calls on protected paths in a local session, and the actions that no permission mode auto-approves. Lucía shouldn't assume every edit will pass.

Edits that the rule does approve silently skip the checks in her `canUseTool` approval callback. A `PreToolUse` hook still runs for them if she wants to inspect those calls.